**Q: My gateway isn't on GKE, Cloud Run or GCE. I was going to write `service_account_json: ${file:/secrets/sa.json}` like my other secrets. Right?**

Leave out the `${file:…}` wrapper. In a Claude apps gateway's `gateway.yaml`, that form replaces the reference with the file's contents, but `service_account_json` expects a file path, not the key itself. No expansion is involved. For a `vertex` upstream (Google Cloud's Agent Platform) hosted outside GKE, Cloud Run and GCE, mount the JSON key file as a secret and give its plain path:

```yaml
upstreams:
  - provider: vertex
    region: us-east5
    project_id: example-prod
    auth: { service_account_json: /secrets/sa.json }
```

Workload Identity Federation with `auth: {}` is the other option for hosts like yours.